**Does the claude-api skill's bundled SDK upgrade file replace the guide on GitHub?**

*The skill comes with `sdk-upgrade.md`, so I assumed it supersedes whatever is in the Anthropic SDK repo.*

It doesn't. The claude-api skill bundles `{lang}/claude-api/sdk-upgrade.md`, where `{lang}` stands for the SDK language. That file is the executable form of an Anthropic SDK major-version upgrade guide, the change list for moving the SDK package across a major version.

Authority stays with the guide in the SDK repository. When the bundled file and the repository guide disagree, the repository guide wins.

For example, if you are taking the Anthropic Python SDK from 0.x to 1.x and the bundled file describes a breaking change differently, follow `https://github.com/anthropics/anthropic-sdk-python/blob/main/MIGRATION.md`.